**Q: Some Claude Code tool spans have no `tool.output` event even though content logging is enabled. Is my collector dropping them?**

Possibly not, because several cases never produce one. In Claude Code's OpenTelemetry traces (beta), the `tool.output` span event, enabled by `OTEL_LOG_TOOL_CONTENT=1`, is written from a call's successful return. A call that raises an error records nothing, whichever tool it was. Successful calls also record nothing when they are:

- calls to tools other than Read, Edit, Write, Bash, WebFetch, WebSearch and MCP tools
- Read calls returning something other than file text, such as an image or PDF
- Edit or Write calls without `OTEL_LOG_TOOL_DETAILS=1`
- WebFetch or WebSearch calls moved to the background so a waiting message could reach Claude; the later result goes unrecorded too